**Runbook: rolling a model change into a live Claude API service**

*Applies to:* a service with conversations in progress that is moving to another Claude model to reduce cost.

**Stage 1: confirm the direction.** If the service runs a model a generation or two behind the current one in its tier, evaluate the upgrade before any cheaper tier. The model string can be the cheapest lever, and in Anthropic's published runs the cheapest upgrade was often the new model at a lower effort setting (effort trades cost for intelligence). The saving is not guaranteed, so measure it on this service's traffic.

**Stage 2a: preparing an upgrade.** Treat it as a migration:

1. Handle the target model's breaking changes.
2. Audit the prompts again.
3. Sweep effort again, starting from the new model's default.

**Stage 2b: preparing a step-down.** For a lower tier:

1. Confirm which parameters and effort levels the tier supports. Include the `thinking` configuration that the code sends today, because the target may reject it.
2. Reset effort to the tier's own default. Defaults and supported ranges vary by model, so a hardcoded level is the wrong starting point.
3. Sweep downward from that default. If the tier has no `effort` support, evaluate it at its single default and nothing else.

**Stage 3: cut over at conversation boundaries.** Start new conversations on the new model and let existing ones finish on the model they began with. Switching inside a conversation cold-starts the prompt cache. There is a second cost where the new model cannot read the previous model's thinking blocks, the reasoning recorded in earlier turns: the conversation continues without that reasoning.